**Claude suddenly had access to a new repository in one of our channels. We run Claude Tag in read-only mode, so who could have done that?**

Several people could have, because read-only mode doesn't fully lock the access that Claude Tag Bundles give. A Bundle holds things like instructions, repositories, plugins, credentials, and domains, and in claude.ai an organization owner or a Claude Tag admin can still create a Bundle or change its contents. Some other people can make limited changes as well.

For a channel's own Bundle, people who can edit that channel can also change what it holds. Any of these changes can affect what Claude can use in a channel. The Claude Tag API is in beta, for Claude Enterprise organizations only.